A self-hosted Claude Managed Agents server that won't start after a switch from another provider to the `gateway` provider may still carry settings that `gateway` doesn't accept. The order of work avoids this failure: take those settings out first, and change the provider afterward. One such setting to look for in the configuration is `inference.model_fallback`.